**`retry-after` beyond the rate limits**

`retry-after` also governs `429` responses that have nothing to do with the per-minute request limits of the Claude Enterprise Plugins API. An upload, a change of the served version, or a marketplace validation can get `429` with `retry-after` when the service briefly lacks capacity for another one. An upload also gets `429` once the organization has gone over its content-scan rate. Every case calls for the same handling: wait out `retry-after`, then send the request again.